The `updated_at.gte` parameter selects by last activity rather than first. On `GET /v1/compliance/apps/sessions/local`, the Compliance API list of Claude Enterprise sessions from users' machines, it returns sessions whose last inference call (a Claude API call made by the client) happened at or after the given time. Its purpose is polling for sessions active since an earlier pass. It can be combined with the `created_at` filters, and ordering and pagination stay the same.

```bash
curl --fail-with-body -sS -G \
  "https://api.anthropic.com/v1/compliance/apps/sessions/local" \
  -H "x-api-key: $ANTHROPIC_COMPLIANCE_ACCESS_KEY" \
  -H "anthropic-version: 2026-10-21" \
  --data-urlencode "updated_at.gte=2026-07-09T00:00:00Z"
```